The Debug Report is the markdown output template of the `/debug` skill in Anthropic's Engineering plugin (knowledge-work-plugins repository). It has four parts: Reproduction, Root Cause, Fix, and Prevention. The bracketed text marks what gets filled in.

```markdown
## Debug Report: [Issue Summary]

### Reproduction
- **Expected**: [What should happen]
- **Actual**: [What happens instead]
- **Steps**: [How to reproduce]

### Root Cause
[Explanation of why the bug occurs]

### Fix
[Code changes or configuration fixes needed]

### Prevention
- [Test to add]
- [Guard to put in place]
```